**The Fireflies connector for Claude is read-only, correct?**

It is not. Besides reading and searching, the Fireflies connector lets Claude act on your meetings. The Claude marketplace listing names these actions: sharing a meeting or removing access to it, moving it to a channel, changing its privacy setting or its title, clipping a soundbite from it, and bringing in a transcript from another app. One of the listing's sample requests shows the clipping action: "Clip the part where the customer describes their onboarding problem." Some of the connector's tools depend on your Fireflies plan.